**Q: Which numbers can I ask about for LinkedIn, Pinterest and Snapchat when I use Windsor.ai for Social Ads in Claude?**

Each platform has its own skill in the plugin, and each skill's description names example metrics:

- `linkedin-ads` covers spend, impressions, clicks, CTR (click-through rate), CPC (cost per click), conversions and leads.
- `pinterest-ads` covers metrics such as CPM (cost per thousand impressions), reach, frequency, conversions and checkouts.
- `snapchat-ads` covers metrics such as swipes, swipe-up rate, video views and purchases.

The lists overlap, because spend, impressions and CPC are named for all three skills. They should be read as examples and not as complete inventories of what each skill can report.